Server-managed settings are one of the Claude Code features that cannot be used with Claude Models on Google Cloud (Anthropic managed), the Claude API that Anthropic runs and that customers reach through their own Google Cloud project. An administrator on this provider still has a way to enforce settings for a team. The replacement is managed settings, which are placed on each machine where a developer runs Claude Code.